**My plan: log in to Claude Console as the Enterprise parent org, grab its Admin API key, use that for compliance. Sound right?**

That plan fails at the first step. A Claude Enterprise parent organization does not appear in Claude Console (`platform.claude.com`). There is also no key to grab, because the parent carries no workloads, no Claude API keys and no Admin API keys. It centralizes identity, SSO and SCIM for the linked organizations beneath it.

The credential that Claude Enterprise organizations use with the Compliance API is a Compliance Access Key (`sk-ant-api01-...`). Create it in claude.ai **Organization settings**, on the **API** page, and not in Claude Console. A new key covers one organization unless you create it at admin.claude.com.